The summary from a dog-show entry agent on `claude-sonnet-5-6` mentioned a folder on the developer's laptop, and he couldn't find where his prompt had named it. The folder came from a failed download's error, which his browser code had passed along unchanged.

He's using the browser toolset class, in beta in Anthropic's Python and TypeScript SDKs, where a driver (the code that operates the browser) writes text that Claude reads. The SDK leaves local paths visible in four kinds of that text:

- a member's error text (a member is one browser action, such as `navigate`)
- the line an action such as `left_click` returns
- a failed download's error
- a dismissed dialog's message

A `ToolError` raised by his URL policy, file policy or `confirm` callable is also delivered to Claude word for word, so he writes those messages without any local path.